Keeping Salesforce opportunity records up to date with no manual data entry is the job of one agent in Shahboz Ibragimov's Claude Managed Agents fleet, the Nakama; it works from recent customer interactions and is named Shoudan, "opportunity." Wrapping up the day's meetings falls to another. That agent goes through the Anthropic sales rep's calendar and the transcripts attached to it, writes a summary per meeting, and uses the shared knowledge base to draft follow-ups. His October 2026 article names it Nokori, "what remains."